`exportMeetingsToCSV(fromDate, toDate, outputPath)` is an example function in the usage reporting guide of the Zoom plugin for Claude (`anthropics/knowledge-work-plugins`). It gathers the meetings in a date range by sending GET requests to `https://api.zoom.us/v2/report/users/me/meetings`. Each request carries four query parameters, `from`, `to`, `page_size` set to 300, and `next_page_token`, and authenticates with a Bearer access token.

```javascript
const response = await axios.get(
  'https://api.zoom.us/v2/report/users/me/meetings',
  {
    params: {
      from: fromDate,
      to: toDate,
      page_size: 300,
      next_page_token: nextPageToken
    },
    headers: { 'Authorization': `Bearer ${accessToken}` }
  }
);
```